Which extras get wrapped and which stay plain text? A developer on a hiking-trail guide asks this while adding three unlisted values to a Java request to Claude: one for the headers, one for the URL, and one for the JSON payload.

The Anthropic Java SDK's pattern separates them by destination. Undocumented headers and query parameters are given as plain strings. An undocumented body property is wrapped in a `JsonValue`, the SDK's raw JSON type, created with `from(...)`:

```java
import com.anthropic.core.JsonValue;
import com.anthropic.models.messages.MessageCreateParams;
import com.anthropic.models.messages.Model;

MessageCreateParams params = MessageCreateParams.builder()
    .maxTokens(1024L)
    .addUserMessage("Summarize the ridge trail")
    .model(Model.CLAUDE_OPUS_5_6)
    .putAdditionalHeader("Secret-Header", "42")
    .putAdditionalQueryParam("secret_query_param", "42")
    .putAdditionalBodyProperty("secretProperty", JsonValue.from("42"))
    .build();
```

All three methods should be fed trusted input data only, for security reasons. What is passed can replace a value the client sets, such as a header, and the SDK can send both values if that name is already set on the builder.